An insurance-quoting chatbot has called Claude through Amazon Bedrock since well before autumn 2026. Its code rewrites earlier messages, and the lead engineer assumes the old account is exempt from errors about thinking blocks on Claude Fable 5.1.

That assumption does not hold. The history-editing check returns a 400 ("bound to a different conversation") when the system prompt, tool list, or an earlier message changed since a thinking block was produced. On models such as Claude Fable 5.1 and Claude Opus 5.5, that 400 is possible but not guaranteed when `thinking.block_binding.prefix_mismatch_behavior` is unset. On Bedrock and Vertex, the possible 400 applies to accounts and projects that first used Claude there on or after August 31, 2026. Earlier ones might or might not get it. Account age doesn't rule the error out, and the fix takes the same work on every account: recover the failing request, then stop editing history.